**Q: My employer gave me a Claude login through its Enterprise plan. I've been assuming my chats are visible only to me. Can the company actually get at them?**

It can. A customer organization on Claude for Work, which includes the Team and Enterprise plans, may access and export data submitted by its Users, and conversation history is one example of such data. This follows from the roles set out under Anthropic's Commercial Terms of Service: your employer is the "Controller" of the data its Users submit, while Anthropic is the "Processor" that handles the data on the employer's behalf. To learn what rules your company has set for using Claude, consult your organization's administrators about its Claude usage policies.